A plant can choose to work with one of its systems through exports, and that choice counts as a decision rather than as a connection still pending. The choice is recorded at onboarding, where the system gets the value `file` in the `### Systems` section of the plant profile. The Claude for Manufacturing plugin states this in its shared reply rules (`shared/replies.md`) under the heading: A system the profile lists as file-based is not "waiting to be connected".